A product manager opens a Claude Code usage report that a developer sent him and sees findings in red, green and blue. He needs to know which ones call for attention and which are just background.

The colors come from three classes defined by the session-report skill in Anthropic's anthropics/claude-plugins-official repository. The class `.take bad` marks waste or anomalies and appears in red. The class `.take good` marks healthy signals and appears in green. The class `.take info` marks neutral facts and appears in blue.

Claude sets the class on the outer element of each one-line finding, as in this red example:

```html
<div class="take bad"><div class="fig">41.2%</div><div class="txt"><b>cc-monitor</b> consumed 41% of the week across just 3 sessions</div></div>
```

For the manager, the red lines are the ones that point to waste or something unusual.